**My service account key is scoped to the whole organization. How do I say which workspace a Rust request is for?**

You name the workspace in a request header. When the key you use with the Claude API is a personal or service account key scoped to the organization, put the workspace ID in the `anthropic-workspace-id` header. The Anthropic Rust SDK (beta) offers a per-request option for this, which lets you choose the workspace on an individual call. That option is described under "Select a workspace" on the Developer API keys page of Anthropic's documentation. The instruction applies to organization-scoped personal and service account keys.